Zero data retention does not extend to every Claude model, because a model can have its own data retention requirement. One model that cannot be used under zero data retention is Claude Fable 5, whose model ID is `claude-fable-5`. It needs a retention period of 30 days, so requests to it must run with 30-day data retention in place.